Claude Opus 5, 4.8, 4.7, 4.6, 4.5, 4.1 and Claude Sonnet 5 don't run the prefix check, the Claude API test that `system`, `tools` and earlier messages are unchanged when a thinking block is sent back. Claude Opus 5.6 does run it. For a conversation that moves to Claude Opus 5.6 from one of those models, an edit can fail the check only if the history already holds blocks from a model with preserved thinking, Claude Opus 5.6 being one such model.